AI Fluency for Scientists, the beta Claude Academy course, is organized into six sections, in this order:

1. Lay the groundwork
2. Give AI the context and goals it needs
3. Build good habits for working with AI
4. Learn to work agentically
5. Find the edge of Claude's evolving capabilities
6. Set benchmarks for the progress that matters to you